AgentExchange is where admins on an organization's Salesforce account request access to the Salesforce in Claude plugin, which brings Salesforce data and workflows into Claude and is in beta. The admin fills out a request form there. Admins then receive an acceptance email with a link to a Salesforce help article, and they complete the setup instructions before the Claude-side configuration begins.